Sign-in method is a setting shown while adding a custom connector to Claude. Claude detects an option for the remote MCP (Model Context Protocol) server, and you check it and change it if the server needs something different. The choices are "OAuth," "API key," and "No sign-in." Picking "OAuth" leads to a second decision about how Claude identifies itself to the server: "Claude's OAuth client (CIMD)," "Automatic registration (DCR)," or "Your own OAuth client."